**One cluster, two environments, different repairs**

Picture a GKE cluster that arrived at 1.37.2-gke.1325000 in the middle of moving self-hosted Claude Managed Agents sandboxes to the `v1beta1` Agent Sandbox API. One environment's install still uses `v1alpha1`, and another's doesn't. If the cluster lists only `v1beta1`, the first environment gets a sandbox chart reinstall and the second gets the owner-reference update from step 6 of the move. If `v1alpha1` is listed beside it, the stored versions need fixing instead. The command that tells you which case applies is:

```bash
kubectl api-versions | grep agents.x-k8s.io
```